**Q: Zoom RTMS transcript language numbers? Need Japanese and Spanish.**

Japanese is 20 and Spanish is 28. These IDs go in `src_language`, the transcript setting that names the language being transcribed. The RTMS troubleshooting guide in the partner-built Zoom Plugin for Claude lists five IDs, which are only part of the full list: 9 for English, 4 for Chinese (Simplified), 20 for Japanese, 21 for Korean and 28 for Spanish.

To fix a transcript to Japanese, set the ID and disable Language Identification (LID), the feature that auto-detects and auto-switches languages:

```javascript
transcript: {
  content_type: 5,
  src_language: 20,  // Japanese
  enable_lid: false  // Fixed language, no auto-switch
}
```